The removal sequence for one install of a Claude Enterprise MCP tunnel (the tunnel stack on one cluster or host) has a fixed order:

1. Record the certificate authority (CA) fingerprints.
2. Move the CA, if the first Docker Compose host leaves while added hosts stay.
3. Test a remaining install.
4. Stop the departing install.
5. Revoke its tokens.
6. Revoke its CA if nothing else uses it.
7. Delete its credentials.

The first three steps all happen before any shutdown.